Fatima is an IT admin at a manufacturer whose engineers use Claude Code through the company's own LLM gateway. She would like them to log in with the same company accounts they use elsewhere, with no helper script involved. An update that shipped the week of December 14–18, 2026 allows this. If an organization runs Claude Code through its own LLM gateway, its admins can set up company sign-in through device management. People then sign in through the organization's identity provider, the service behind their company accounts, and no `apiKeyHelper` script is needed. Fatima's company meets the condition because it runs its own gateway, so she does the setup through device management and the engineers sign in through the identity provider.